`narrative.md` is the model-authored running executive summary of a `/claude-api hillclimb` run. It covers every harness change made so far and the effect of each, not only the latest round. The summary is one short paragraph, written after reading all the `vN/change.md` rationales and `vN/summary.json` results. It states which variant currently wins on the eval and explains why in terms of the changes.